`user_id` and `email` are the two identifying fields on each member object returned by the Claude API's List Compliance Group Members endpoint (`GET /v1/compliance/groups/{group_id}/members`). `user_id` is a string containing the member's user identifier in tagged ID form, such as `user_01WxYzAbCdEfGhJkMnPqRsTu`. `email` is a string containing the member's email address, such as `jane.doe@example.com`.